**Where do I import the confirm context type, and what's on it?**

*Browser toolset, approval callback. Need the import path and fields for Python and TypeScript.*

The type is `BetaConfirmContext`, the argument passed to the `confirm` callable of the browser toolset (beta) in Anthropic's SDKs. Python gets it from `anthropic.tools.browser`, and TypeScript from `@anthropic-ai/sdk/helpers/beta/toolsets`.

`member` holds the name of the browser action Claude is calling. `input` holds the call's input, and in Python you convert it with `.to_dict()`. The page's URL is `tab_url` in Python and `tabURL` in TypeScript. Handle a missing URL, because it can be `None` or `undefined`.

```python
from anthropic.tools.browser import BetaConfirmContext

def confirm(context: BetaConfirmContext) -> bool:
    name = context.member
    call_input = context.input.to_dict()
    page = context.tab_url  # can be None
    ...
```